Running Claude Managed Agents on Claude Platform on AWS leaves no storage geography to pick, yet sessions still have one: `"us"`. Where the value is configured in the Claude Console, Managed Agents follows that configuration. The control involved, which covers at-rest storage and endpoint processing such as code execution, is workspace geo, and on Claude Platform on AWS it is not configurable.